The Compliance API's remote session endpoints are the part of the API that returns transcripts of Claude Tag sessions started in Slack. Their coverage includes sessions on a self-hosted runner pool, so those transcripts come back through the same endpoints. Anthropic described this capability on November 3, 2026, as in beta and available to Claude Enterprise organizations.